A figure derived from sensitive numbers gets the same handling as those numbers in the Claude for Manufacturing plugin. That is why downtime cost per hour is marked sensitive: it comes from the labor rate, the burden rate and the margin rules, all three of which carry the sensitive marking. One commercial value falls outside the group. It is kept internal but is not confidential in the same way, and it is the scrap costing basis.